Seven numbered helper results clutter a doctoral student's write-up, and she cannot decide which deserve their own heading and which should dissolve into the main argument.

The Presentation Pass Prompt of Anthropic's math-olympiad plugin, which directs the polishing of verified proofs and lives in `presentation_prompts.md`, gives a rule under "Lemma granularity." A lemma is inlined, meaning folded into the main proof, if it is used once and its proof is at most 3 lines. A lemma stays standalone if it is used twice, or if its statement alone clarifies the structure, even when its proof takes 1 line. Those that stay standalone get descriptive names: "Combinatorial dimension bound" rather than "Lemma 2". For each of her seven results, the student counts the uses, counts the lines of proof, and asks whether the statement by itself shows readers how the argument is built.